**Q: What happens in StockPilot if there are too many at-risk SKUs to get through in one go?**

The reorder-policy skill covers this in its prioritization rules. If Claude cannot action every at-risk SKU in one pass, the skill tells it to report three things: how many SKUs it handled, how many remain, and the IDs of the remaining SKUs. The stated purpose of listing the IDs is that the next run picks them up. StockPilot is the example inventory-management agent from Code with Claude 2026 Workshop W5, and the skill is in Anthropic's `anthropics/cwc-workshops` repository, whose workshop materials are not maintained.